An admin may notice that Anthropic Human Review, the review of automated safety findings by Anthropic's team, is always off in certain Claude Platform workspaces. That state holds for any workspace using Enterprise Frontier Safeguards, the feature for bringing one's own storage and doing one's own review. Review there falls to the organization's team, which gets a Safety Case rather than Anthropic's team getting the work.